A solicitor's assistant is putting together the paperwork for a property sale in NSW. He has to work out which certificates apply, order them and deal with the front pages, and he asks whether a Claude plugin has tools for that stage.

InfoTrack, the Claude marketplace plugin for Australian legal, property and compliance searches, lists four contract preparation tools, all with the `contract_prep__` prefix:

```
contract_prep__create_nsw_contract_orders
contract_prep__get_applicable_certificates
contract_prep__order_certificates
contract_prep__update_front_pages
```

The names line up with his list: creating NSW contract orders, getting the applicable certificates, ordering certificates and updating front pages. Only the first has a state in its name. InfoTrack's listing names conveyancing as one of the workflows that its data powers within Claude.